The `Content-Encoding` of a request to the Claude API's Create a Message endpoint can go wrong in two ways, and both end in status 400. If the encoding itself is not a supported one, `error.details.error_code` is `request_body_encoding_unsupported`. If the trouble lies in the body, which is not valid for the stated encoding, the code is `request_body_encoding_invalid` instead.